Linked billing is a feature of the Claude Platform that Anthropic introduced on November 17, 2026, in beta. It concerns how Claude API usage on third-party platforms gets paid for: a customer links a Claude Platform organization to the platform, and usage is billed to that organization without an API key being shared. Anthropic's announcement describes it as giving platforms a simpler, more secure way to offer Claude.